# Questions and answers: steering Claude Code agent teams

Agent teams are experimental and need `CLAUDE_CODE_EXPERIMENTAL_AGENT_TEAMS=1`. One Claude Code session acts as the lead, and the sessions it spawns are teammates.

**How do I tell the team what to do?**
Describe it to the lead in ordinary language. Working from your instructions, the lead coordinates the team, assigns tasks and delegates.

**My `teammateDefaultModel` value does nothing. Why?**
Claude Code v2.1.234 removed it, and a value left behind is ignored. Put the model in your prompt, as in "Use Sonnet for each teammate."

**I asked for `opus`, but an `availableModels` allowlist blocks that alias. What runs?**
Claude Code checks every teammate's selected model against the allowlist. On the Anthropic API and Claude Platform on AWS, a blocked family alias resolves to the newest version of the family that the list permits. Providers with provider-specific model IDs don't get this substitution.

**What if no family substitution is possible?**
That happens with a blocked value that isn't an alias, with an alias on a provider where substitution doesn't operate, and with a family that has no permitted version. The teammate then runs on the lead's model. If `CLAUDE_CODE_SUBAGENT_MODEL` is set, Claude Code tries it first and applies the same allowlist rules to it.

**Teammate panes won't open in my iTerm2 window. What can I change?**
Switch the display setting to iTerm2's own panes, then restart Claude Code:

```json
{
  "teammateMode": "iterm2"
}
```

After this change, teammates start only if Claude Code is running in iTerm2 and the `it2` CLI is set up.